**Rated chats for Claude Science users**

A rated chat is one in which a user submits feedback by rating a reply on claude.ai or in Claude Desktop. Doing so sends the entire current conversation to Anthropic for future improvements to its products and safety models. This applies to people who have used Claude Science with their personal account, when that account is on a Free, Pro, Max, or Ultra plan, or in a Team or Enterprise organization whose admin has turned on **Rate chats**.